**Decision guide: paying for the Claude API and knowing whom to contact**

How a team pays for the Claude API depends mainly on whether it has a standard account or is an enterprise customer. All payments are in USD in either case.

| Situation | What to do |
| --- | --- |
| Standard account, ready to pay | Use a major credit card. |
| Need to add credits or change the card on file | Go to the Billing page in the Claude Console, `platform.claude.com/spending/billing`. |
| Enterprise customer whose finance team prefers invoices | Arrange invoicing; other payment methods can also be arranged. |
| Enterprise team that wants to evaluate before committing | Ask sales about a trial at `claude.com/contact-sales`. |
| A pricing question that none of these rows answers | Email support@anthropic.com. |

Consider a two-person startup whose company card is expiring. It has a standard account, so the task is self-serve: the same Console page that sells credits is where payment methods are managed.

A larger company may have a different problem. Suppose its accounts payable group pays vendors by invoice and does not want API spending on a card. Enterprise customers are not limited to cards, and the company can set up invoicing or another method.

If that company hasn't yet decided to adopt the Claude API, the first conversation is about evaluation. Because nobody can start a trial on their own, a trial for enterprise assessment has to be requested from the sales team.